**Q: Slightly worried. If my federation rule's `subject_prefix` is `billing-api`, does a workload whose subject is `billing-api-test` get Claude API access as well?**

No. The name suggests otherwise, but in a Workload Identity Federation rule's `match` block, `subject_prefix` is an exact match against the JWT's `sub` claim. A value of `billing-api` accepts that subject and nothing longer.

Prefix behavior starts only when the value ends in `*`. With `billing-api*`, any `sub` that begins with the characters before the asterisk passes this matcher, and `billing-api-test` would be among them. The comparison is also case-sensitive, so `Billing-API` doesn't match `billing-api`.